Check A6 of Anthropic's binder-gauntlet skill is a specificity and cross-reactivity panel, run when sequences are available or can be staged. Each designed binder is co-folded against the target's closest human paralogs, same-family domains and 1–2 unrelated same-fold decoys, where low confidence is the wanted result. It is also co-folded against mouse and cynomolgus orthologs, where cross-reactivity is usually wanted for animal models and is reported as such. The skill says to state that co-folding confidence discriminates on-target from off-target only roughly.